**Q: Setting up the Claude Cookbook's "Tool search with embeddings" notebook. Which packages do I need, and how do I avoid pythran build trouble?**

Run the recipe's install line in the Python notebook:

```python
%pip install --only-binary :all: -q anthropic sentence-transformers numpy python-dotenv
```

That installs four packages: `anthropic` (the Claude Python SDK), `sentence-transformers`, `numpy` and `python-dotenv`. The `--only-binary` option is there specifically to avoid build issues with pythran, so keep it in the command. The `-q` flag only reduces how much is printed to stdout. After the install finishes, you may need to restart the notebook kernel before the updated packages can be used.